**The Wealthbox plugin for Claude: an overview**

Wealthbox is the name of a plugin listed in the Claude marketplace on claude.com. It supplies advisor workflows for Wealthbox CRM (customer relationship management), and its listing names five areas of work: onboarding data orchestration, client service request tracking, recommendation and suitability records, client meeting preparation, and identifying clients affected by external changes.

The plugin packages this work as five skills, each a named workflow for one of those areas. They are `document-recommendation-suitability`, `identify-clients-affected-by-change`, `manage-client-service-request`, `orchestrate-onboarding-data` and `prepare-client-meeting`.

Two of the skills are described as drawing on connected systems. The first, `orchestrate-onboarding-data`, covers onboarding. According to the listing, it builds a verified onboarding data set from uploaded materials and connected systems. Where those inputs conflict with one another, the skill reconciles them, and it then routes the resulting information and work to Wealthbox.

The second, `prepare-client-meeting`, looks ahead to a conversation that has not yet happened. It synthesizes the complete client relationship across connected systems and turns that into a concise, decision-ready briefing. The upcoming meeting can be with a client or with a prospect.

These two skills differ in what they produce. The onboarding skill yields a verified data set, with information and work routed into Wealthbox, while the meeting skill yields a briefing for a particular upcoming meeting.